**How long do Claude apps gateway tokens last, and should I change it?**

One hour by default. The optional `ttl_hours` field in the `session` block of `gateway.yaml` sets the lifetime of the bearer tokens the gateway mints after sign-in, and its default is `1`.

```yaml
session:
  jwt_secret: ${JWT_SECRET}
  ttl_hours: 1
```

When your identity provider (IdP) issues refresh tokens, the CLI silently refreshes before expiry. A shorter lifetime deprovisions faster, while a longer one makes fewer round-trips to the IdP. If the IdP can't issue refresh tokens because `offline_access` is unavailable, there is no silent refresh, so raise the value to `8` or `12`.